Stopping early in an incremental read of the Compliance API Activity Feed leaves the most recent activities behind. A request with `before_id` yields the page next to the cursor, so anything from the response's `first_id` up to the present is still unfetched and remains so until the loop is completed or run again.

```text
GET /v1/compliance/activities?before_id={cursor}&limit=5000
```

Keep repeating this request with each new `first_id`. The signal that the read has caught up, and that the cursor may be persisted, is `has_more` being `false`.